A travel company is building two things: a chat helper that makes direct model calls, and a longer-running agent that assembles full itineraries. Both need Claude to reason through dates and connections before replying, and the team wants one platform that covers both.

The capability is thinking, which lets Claude work through a problem before it answers. Three platforms offer it through both the Messages API and Managed Agents, for all models:

- Claude API
- Claude Platform on AWS
- Claude Models on Google Cloud (Anthropic managed)

On any of these, the chat helper can use the Messages API, where thinking is on by default and the `thinking` field turns it on for a model that has it off by default. The itinerary builder can run on Managed Agents, where thinking is always on and the agent definition has no `thinking` field.